**Q: Once I've handed an ongoing job to Claude Tag, I can leave it alone, right? I wrote a pretty thorough handover message.**

A: The handover message isn't the last step. Correcting Claude as it goes is part of running an ongoing job in Claude Tag. When Claude surfaces something useful, say so in the thread, and do the same when it misses something. Then save the pattern. Feedback goes both ways, covering the good catches as well as the gaps. Corrections, through memory and channel instructions, are how Claude learns the way your team thinks.